Before anyone in an eligible Claude Enterprise organization can chat with Claude about how the organization uses Claude, two switches have to be flipped, and a wait of a few days for usage data may follow. The organization-level switch belongs to an Owner and sits under Organization settings > Organization > Capabilities > Analytics. The personal switch comes second, and every would-be user sets it under their own Settings > Capabilities. Both turn on Smart Reports MCP, which Anthropic announced in beta on Dec 17, 2026.